Client-side MCP helpers and the MCP connector suit two different MCP setups on Claude Platform. The helpers are SDK utilities that convert between MCP types and Claude API types, meant for developers who run their own MCP client, for example for local servers, prompts or resources. The connector removes the need for such a client: it connects Claude to remote MCP servers so that Claude can call their tools.